Leaving an orphaned object outside Terraform state has a cost: the following apply with the Anthropic Terraform provider (`anthropics/anthropic`) can fail, or can create the object a second time. Such objects come from failed creates and interrupted applies. The remedy is a standard import, done in five moves: declare an `import` block naming the object's import ID, run the command below to generate its resource block, add the values the generated file is missing, verify with `terraform plan`, and apply.

```bash
terraform plan -generate-config-out=generated.tf
```